A lab head is looking over a student's shoulder at an automatically proposed analysis command and asks what ought to be checked before anyone launches it.

The GEO/SRA acquisition guide in the nextflow-development skill of Anthropic's bio-research plugin marks this moment as a decision point. After `sra_geo_fetch.py` generates a samplesheet, it suggests an nf-core command, for example:

```
nextflow run nf-core/rnaseq \
    --input samplesheet.csv \
    --outdir results \
    --genome R64-1-1 \
    -profile docker
```

Three things are to be reviewed and confirmed. The first is whether the suggested pipeline is correct. The second is whether the genome reference, here `R64-1-1`, is right for the organism. The third is whether additional pipeline options are needed. Once those are settled, work goes back to the skill's main SKILL.md workflow at Step 1: Environment Check, which is where pipeline execution proceeds.